**`fetchAllUsers` in the Zoom plugin's GraphQL reference**

`fetchAllUsers` is a JavaScript function in the GraphQL reference of the partner-built Zoom plugin for Claude, and it retrieves every page of users from the Zoom GraphQL API (beta). It begins with `cursor = null` and `hasNextPage = true`. Each pass queries `users(first: 100, after: $cursor)`, collects the nodes, and refreshes both variables from `pageInfo`. The loop ends once `hasNextPage` is false. The helper `graphqlQuery` POSTs the query and variables to `https://api.zoom.us/graphql` and returns the response's `data`.

```javascript
async function fetchAllUsers() {
  let allUsers = [];
  let cursor = null;
  let hasNextPage = true;
  
  while (hasNextPage) {
    const result = await graphqlQuery(
      `query($cursor: String) {
        users(first: 100, after: $cursor) {
          edges {
            node { id email firstName lastName }
          }
          pageInfo {
            hasNextPage
            endCursor
          }
        }
      }`,
      { cursor }
    );
    
    allUsers.push(...result.users.edges.map(e => e.node));
    hasNextPage = result.users.pageInfo.hasNextPage;
    cursor = result.users.pageInfo.endCursor;
  }
  
  return allUsers;
}
```